**Reporting an issue from early in a long session**

A problem that occurred early in a long Claude Code session might predate a context compaction. To make such issues easier to triage, the May 22, 2026 release (2.1.149) began including the pre-compaction part of the conversation in the reports produced by the `/feedback` command.